An application that wants a different Claude model to handle the next turn might be tempted to delete earlier thinking blocks or to track one transcript per model. Both steps are wrong on the Claude API. For a move such as Claude Fable 5.1 to Claude Opus 5.5, the code sends the same complete history, reasoning included, under the new model ID. This is how a mid-conversation model switch is done with preserved thinking, the feature that determines which returned blocks a model can use.